**I'm an admin of our Claude organization. How do I get a token for the Admin API from my terminal?**

Use the latest version of the `ant` CLI to obtain an access token with the `org:admin` scope. These commands alter environment variables, so run them in a shell that you reserve for administration:

```bash
ant profile list

unset ANTHROPIC_API_KEY

ant auth login --profile admin --admin
export ANTHROPIC_AUTH_TOKEN=$(ant auth print-credentials \
  --profile admin --access-token)
```

In the output of the first command, an asterisk marks the active profile. Write it down so you can return to it. Unsetting the key lets the token take effect. The login uses a separate profile named `admin`, and `--admin` adds `org:admin` on top of the scopes that a sign-in normally requests. The last command exports the token for the SDK and CLI.